# Setting tool permissions for a plugin's MCP server

Administrators of Claude Desktop on 3P can control how Claude may use a plugin server's tools through one of two keys, always spelling the server name exactly as it appears in `.mcp.json`. One option is listing the server by name in `orgPluginSettings`. The other is a `managedMcpServers` entry holding `"transport": "policy-only"`, the server's `name`, and a `toolPolicy`; it opens no connection. If both are configured for the same server, the policy-only entry wins and the `orgPluginSettings` values for that server are ignored.